Treat a Claude API feature that is still in beta as uncovered for protected health information (PHI) unless you find it explicitly marked eligible. That default comes from the Business Associate Agreement (BAA), which generally does not extend to beta features, and the explicit listing to look for is in Anthropic's data retention feature eligibility table. Two other items, flagged content and legal holds, also sit outside the arrangement that the BAA supports, which Anthropic calls HIPAA readiness.